A school district's systems administrator already requires the district's central login for Claude on their Enterprise plan. Teachers have begun entering a lesson-planning app with their Claude accounts, and she wants that app to insist on the district login too. She is searching Claude's settings for a way to push the rule onto the app.

The setting she needs lives in the lesson-planning app. With signing in to other apps with Claude, a beta feature on Team and Enterprise plans, an organization requires single sign-on (SSO) in the other app by using that app's admin settings. Her existing requirement still applies on the Claude side: teachers keep logging in to Claude through SSO, because this feature doesn't bypass it.